**A policy listing blocks deletion**

While your organization's policy names a bucket, Anthropic won't delete its record of that bucket, known as an External Storage, in the customer-owned storage feature of Enterprise Frontier Safeguards (beta). The order of work is to edit the policy in the Claude Console so the bucket is no longer on it, then repeat the Admin API delete request. The failed attempt identifies this cause with the `error.details.error_code` value `external_storage_in_workspace_policy`.